**Can Claude draft our SOX process documentation, or only answer questions about it?**

*I'm a controller and I spend every cycle turning walkthrough notes into documents. Is there a Claude product that does the actual drafting?*

Yes, Claude Cowork does this. SOX and controls documentation is one of its use cases for finance teams, estimated at 10 minutes. You supply the walkthrough notes for a process, and Claude drafts three deliverables from them. One is the process narrative. Another is the risk and control matrix, usually shortened to RCM, which maps each risk to its control, owner and frequency. The last is a flowchart of the process. All three are drafts for you to review.